Wedia, the digital asset management provider, became able to process 20,000-30,000 new client images per month after integrating Claude, according to Anthropic's case study. The images are handled with automated metadata, meaning descriptive information such as captions is generated by the system instead of being entered by hand. The study says that reaching this volume removed a major bottleneck in Wedia's workflow.